The Canopy build plan, which tells the coding agent in Anthropic's archived `riv2025-long-horizon-coding-agent-demo` repository what project management app to build, specifies a full-stack serverless monorepo with five parts. A shared package holds Zod schemas that define the API contract. The frontend is a React single-page application (SPA) deployed to S3 and CloudFront. The backend consists of Lambda handlers behind API Gateway (HTTP API). DynamoDB with single-table design is the database, and an AWS Cloud Development Kit (CDK) stack defines all resources.